**Four mistaken beliefs about Claude async tool loops**

These beliefs concern Anthropic's Python tutorial loop for async tools on the Claude Messages API, for models that support them. The loop answers a slow call at once with a running result and sends the outcome later as a late result.

*"The cleanup at exit tells Claude that the work stopped."* It makes no API request. It only adds results to the `messages` list, which the tutorial program throws away on exit. The results count only if the application saves `messages` and resends the conversation, and the moment to save is directly after the cleanup, on failed runs too.

*"A crash in a quick tool is harmless, since cleanup still runs."* An error that ends the loop takes Claude's response with it, along with any late results that were about to go out. The calls behind those results stay `running`, and a later resend can return the `unexpected tool_use_id` error. A failing quick tool, or a slow tool that can't start, should get a `tool_result` with `"status": "failed"` while the loop continues.

*"Ten retries ride out any outage."* With `anthropic.Anthropic(max_retries=10)`, the retries are usually spent in less than a minute, longer when the API says how long to wait. A failed last retry, or an error that the SDK doesn't retry, ends the loop and stops the running work. Surviving that takes code that catches overload and connection errors and resends, with a delay and a limit, while calls run.

*"`status` identifies a progress update."* A call's first running result and a progress update carry the same `status`, so the results helper needs another way to separate them. The tutorial's collecting code sees only finished calls and must learn to handle new output. A skipped update's output is kept, and no request is sent.